The wait tool (`wait_20261101`) gives Claude something to call on the Claude Messages API when a slow custom tool call is running and it has nothing left to do or say until the result arrives. Without it, Claude could only check on the work repeatedly or end its turn with nothing to say. Waiting isn't the only path: when Claude has a report or an answer for the user, it can deliver that and end its turn. The tool is part of async tools, supported on Claude Opus 4.8 and newer models, and the application answers its calls.